**Tracing a script that the agent launches**

Lucas, a data engineer, has a migration script that emits its own OpenTelemetry spans. A Claude Agent SDK agent now runs that script through the Bash tool, and he wants the script's internal steps to show up under the agent's command, not in an unrelated trace.

The Claude Code CLI, which the SDK runs as a child process, handles the handoff. When trace-context propagation is enabled, it forwards `TRACEPARENT`, the W3C value that identifies a parent span, to every Bash and PowerShell command it runs. If a command launched through the Bash tool emits its own spans, they nest under the `claude_code.tool.execution` span that wraps the command.

Lucas can then open that execution span and read the migration's steps beneath it. The agent's spans require `CLAUDE_CODE_ENHANCED_TELEMETRY_BETA=1` and a traces exporter. Tracing is in beta, and span names may change between releases.